A video studio's assistant starts long render jobs. Whenever the developer reports partial progress to Claude, he pastes in the whole render log from the first line, with no hint of whether the job is done.

With async tools on the Claude Messages API, a progress update is a later `tool_result` block that has the original call's `tool_use_id` and `status: "running"`. Two rules shape its `content`. The text should say that the work is still running. Apart from the job ID, it should hold only output that has not been sent before. His application therefore tracks how much of the log has gone out and sends only the new lines:

```json
{
  "type": "tool_result",
  "tool_use_id": "toolu_01",
  "content": "Job 12 is still running. Scene 4 rendered.",
  "status": "running"
}
```